Until a developer deletes them, transcripts in Claude Managed Agents stay stored. Deletion by you is what ends their persistence. This retention behavior goes with the nature of the resource that the transcripts belong to: in Managed Agents, which is in beta, Claude does its tool work inside sessions, and sessions are stateful resources.